# Which section of a smart report answers your question?

A smart report, available on Claude Enterprise plans, analyzes how a team uses Claude and presents its findings in named sections. Four of them are easy to confuse, so it helps to match each one to the question it answers.

**"What kinds of things are we making with Claude?"** Read Deliverables produced. It groups sessions by type of output, with analysis, documentation, content drafts, and code as examples of those types.

**"What came out of each session?"** Read Task outcomes. Where Deliverables produced collects sessions under output types, Task outcomes shows what each session produced.

**"Is documentation cheaper to produce than code?"** Read "Cost per session by type of output." For each kind of output it reports the average spend per session, so cheap and expensive outputs can be told apart. The figure is an average for the output type and does not describe any single session.

**"What is getting in people's way?"** Read Most common pain points. It arranges obstacles by category, such as tool failures, rework loops, approval or sign-in gating, output that didn't match what was asked for, or a connector that hadn't been set up. Clicking into a category brings up more information about it.

A team lead who suspects that content drafts are costly and often need redoing would use two of these sections. The cost section shows the average spend per session for content drafts, and the pain points section shows whether rework loops appear among the team's obstacles.